**When token refreshes for a linked customer fail**

Before asking a customer to approve your Claude Platform OAuth (beta) app again over a refresh failure, check two things: whether a suspension explains it, and whether the cause lies on your own side. If neither does, relinking is the remedy for a Linked billing connection that has a refresh token. This covers a failure that led you to stop refreshing that customer, and a refresh that came back with `invalid_grant`.